"A reader who verifies everything verifies nothing" is the argument for grading legal citations by how much checking they need instead of marking them all alike. Under that logic, a citation that Claude draws from model knowledge gets one of three tags, `[settled]`, `[verify]` or `[verify-pinpoint]`, so the real verification work becomes visible. Removing the tags or merging them together is forbidden. The scheme belongs to the use-case-triage skill, which classifies proposed AI use cases in the ai-governance-legal plugin of Anthropic's claude-for-legal repository.